**Q: Is lowering the compaction trigger on Claude Haiku 5.5 cheaper simply because fewer tokens get sent?**

That accounts for a small part. Most of the saving comes from avoiding Claude Haiku 5.5's higher prices for prompts over 100,000 tokens. In Anthropic's October 21, 2026 test of Messages API compaction at a token threshold, cost per request was $0.00605 USD with the default trigger of 150,000 tokens and $0.00181 USD with a trigger of 90,000, measured from the request after the first compaction through the last compaction. (The trigger is the prompt size at which the conversation gets summarized.) Repriced with every prompt at the rates for prompts up to 100,000 tokens, the default would cost $0.00206 USD per request, and the 90,000 trigger would save only 12%.